**Q: My study is small, short and low-risk, with internal monitoring. I believe it can go without an outside safety board under the clinical-trial-protocol skill. Correct?**

Correct, according to the Section 10.6 guidance in Anthropic's clinical-trial-protocol skill (anthropics/healthcare repository). A data and safety monitoring board or safety monitoring committee (DSMB/SMC) is not required for low-risk, short-duration, small studies with internal monitoring. Without one, the medical monitor or sponsor does internal monitoring with periodic safety review, and the institutional review board (IRB) reviews at continuing review.

The guidance requires a DSMB/SMC for high-risk studies with mortality or morbidity endpoints, serious toxicities, vulnerable populations, blinded trials with interim analyses, large multi-site trials and NIH-funded studies (risk-based). The skill's protocols are preliminary and require professional consultation.